A platform engineer at an online retailer must label a few hundred Claude projects by business unit. Many are private and belong to colleagues, so he has been messaging each one and asking them to add the label themselves. Half haven't answered.

He had to ask because, in claude.ai, only people who can edit a project can set its tags. An Admin API key with the project tag scopes isn't held to that limit. Through project tags in the Claude Admin API (beta, header `ce-project-tags-2026-10-09`), such a key reads and sets tags on projects across its organization, private projects included. The exception is projects that return a `404` error.

He can loop over the project IDs and call Update Project Tags, `POST /projects/{claude_project_id}/tags` under `https://api.anthropic.com/v1/organizations/apps`. Any project that answers `404` goes on a list for separate follow-up.